**Q: Background workflow runs are billed outside the session's budget, right? Also, I set the amount to "500" expecting $500.**

Both points need correcting. In Claude Managed Agents (beta), a session budget caps the session's spend with workflow runs included. Its amount is in cents, so "500" is $5.

Set the budget when you create the session, because an existing session can't have one added. When spending reaches it, the runs pause. Raising or removing the budget resumes the runs that it paused, with one exception: a run that an interrupt also paused doesn't resume from the budget change. Workflow runs come with the `multiagent_20261001` type, which isn't available on Amazon Bedrock.